`request_id`, `error` and `type` make up the top level of the JSON body in a Claude API error response. The outer `type` holds the string `"error"`. The `error` field is an object with its own `type`, which names the error type, and a `message`, which describes the problem. This body reports a 400 caused by a missing `max_tokens`:

```json
{
  "type": "error",
  "error": {
    "type": "invalid_request_error",
    "message": "max_tokens: Field required"
  },
  "request_id": "req_011CSHoEeqs5C35K2UUqR7Fy"
}
```